A vendor that wants its legal research tool or document system to work with Anthropic's legal plugins has two choices to make about the connection itself. For auth it picks OAuth or an API key, and for transport it picks streamable HTTP or SSE (server-sent events). Either way, the result should be a remote Model Context Protocol (MCP) server served over HTTPS. This is the first criterion for a good connector in the CONNECTORS.md guide of Claude for Legal.